Soomin Syd Kim, Project Director at Brian Impact Foundation, summed up the nonprofit's work with Anthropic in a customer case study: "Partnering with Anthropic has helped our team of 13 discover a larger number of fellowship applications and review every application more thoroughly." She added that this enables the foundation to increase equity in its fellowship application process.